**Sneaker release day and a two-word verdict**

During limited sneaker releases, an online store has Claude look over each order for signs of fraud before it completes. Buyers never see a text box for this step. The developer, documenting the feature, wonders how to describe it when the shopper neither writes a request nor reads a reply.

Claude Platform labels offerings promptable or non-promptable according to what end customers can do, and a fraud check is a typical non-promptable one. Its reason is limited instructions and output, both together. On the instruction side, all the buyer does is make a purchase. On the output side, the result is "Approved" or "declined." Among the typical non-promptable examples, the fraud check alone carries that combined reason; the others list fixed output, limited instructions, or limited output. The store should confirm that its own check behaves this way, since the example describes a typical version.